**Moving an old app to a newer version of the shared library**

A contractor inherits an internal dashboard that is several releases behind on the client's shared UI library. Before upgrading, she needs to know what will stop working and what to change. She plans to do the work with Claude and wants it to have the client's own upgrade information.

If the client's organization uses Tseha, which is listed in the Claude marketplace, its component updates cover this. Component updates are two things: breaking changes between package versions, meaning changes that existing code has to be adjusted for, and migration guidance for moving between those versions.

The first tells her what the upgrade affects, and the second tells her how to handle it. Tseha exposes a tool named `get_component_updates`. Because Tseha is read-only, it supplies this information and does not write changes itself.